A broadcast engineer at a community radio station is writing a Linux program that joins a Zoom session, sends chat messages, records and streams. He already holds the main library object and needs to know how to reach each feature from it.

In the Zoom Video SDK, the `IZoomVideoSDK` object hands out one helper per feature, each as a pointer. The Zoom plugin's Video SDK Linux guide, in Anthropic's knowledge-work-plugins repository, lists seven getters:

```cpp
IZoomVideoSDKAudioHelper* audio = video_sdk_obj->getAudioHelper();
IZoomVideoSDKVideoHelper* video = video_sdk_obj->getVideoHelper();
IZoomVideoSDKShareHelper* share = video_sdk_obj->getShareHelper();
IZoomVideoSDKChatHelper* chat = video_sdk_obj->getChatHelper();
IZoomVideoSDKRecordingHelper* rec = video_sdk_obj->getRecordingHelper();
IZoomVideoSDKLiveStreamHelper* stream = video_sdk_obj->getLiveStreamHelper();
IZoomVideoSDKLiveTranscriptionHelper* transcription = video_sdk_obj->getLiveTranscriptionHelper();
```

For his program, the chat, recording and live stream helpers are the ones to fetch. Here `video_sdk_obj` is the object returned by `CreateZoomVideoSDKObj()`.